`between_tools` is a thinking type that Claude Opus 5.6 rejects, and code written for Claude Sonnet 5.5 has to drop it when migrating. On Claude Opus 5.6, a Messages API request omits `thinking` or sets its type to `"adaptive"`. The same migration brings a data retention requirement, which must be met; otherwise requests can return a 400 error.